**`disableRemotePreviewScripts`: checking the Browser pane in Claude Desktop**

`disableRemotePreviewScripts` is the managed setting that keeps HTML previews in SSH and WSL sessions of Claude Desktop's Code tab from running scripts. After setting it and restarting Desktop, test a computer by opening any HTML file from an SSH or WSL session in the Browser pane, then read the notice above the preview. A notice that says nothing about scripts means scripts still run there. Check three things: Desktop's version (the Browser pane needs v5.1231.0 or later), where the key was placed, and that its value is the JSON Boolean `true`.

```json
{ "disableRemotePreviewScripts": true }
```